Expansion into a second AWS Region is on the roadmap for a fitness-coaching platform that serves Claude Opus 5.6 to gyms through Amazon Bedrock. Months ago, someone configured the account's data retention from the terminal, and nobody remembers the command or whether running it once was enough.

The gyms don't use Enterprise Frontier Safeguards (EFS), the feature that keeps retained prompts and responses in storage the customer controls. Serving such end customers Claude Opus 5.6 or Claude Fable models requires the account's retention mode to be `aws_review`, which this AWS CLI command sets:

```bash
aws bedrock put-account-data-retention --mode aws_review --region us-east-1
```

Once was not enough. The mode is set per Region, so the team runs the command again for each Region it uses, replacing `us-east-1` in `--region` with that Region. If the gyms' requests are retained, Amazon stores and reviews them.